**Q: Which user preferences must Canopy remember after a page refresh?**

Three are refresh-tested in scenario 12 of prompts/canopy/BUILD_PLAN.md, the specification for the Canopy project management app in the archived anthropics/riv2025-long-horizon-coding-agent-demo repository: the theme, the default project and the collapsed state of the sidebar. Switching from Light to Dark in User Settings must update the UI immediately, and the dark theme must persist after reloading. A default project, once set, should auto-load when the user returns home and refreshes. The scenario also changes the date format preference and verifies that dates on issues display in the new format, before switching back to the Light theme.